Searching a finished hillclimb `report.html` or `state.json` for the adapter's top-level diagnostics turns up nothing, and that is by design in Claude Platform's eval report tooling. Such messages may expose filesystem error text or absolute paths, so the build removes them ahead of writing either file. To read them, run `build-report.mjs` with `--check` and look at stderr. The values printed there are the `warnings`, `errors` and `trace_stats` that `load()` holds in memory.